Scrolling through a CI log, a developer at a sneaker brand finds the names of next season's unannounced shoes. They come from the memory content of a shopping agent that the team manages with Terraform, and the pipeline printed them while previewing a change.

This is normal behavior for the Anthropic Terraform provider, which is in beta. Terraform keeps configured values in plain text in its state, and plan output shows those same values. They travel wherever a plan is posted, pull-request comments and CI logs included. For Managed Agents resources, that covers system prompts, custom tool schemas, memory content, and skill files written as `content`.

To keep the shoe names out of future plans, the developer marks the value as sensitive. That hides it from plan output, though state still stores it. Write-only arguments, such as a vault credential's `token_wo`, appear in neither plans nor state.